**One status code, five extended thinking mistakes**

Five different mistakes in a Claude API extended thinking request produce the same kind of response. The model may have no extended thinking. `budget_tokens` may be below 1,024, may reach `max_tokens` without interleaving, or may exceed the context window under the interleaved thinking beta. Or `tool_choice` may force tool use. Each has its own message and its own fix, but all of them arrive as a 400 `invalid_request_error`.